**Two keys, kept separate**

Reusing your Google Cloud Storage bucket's encryption key for a Claude Platform workspace is the wrong choice when setting up customer-owned storage in the Enterprise Frontier Safeguards beta. The bucket keeps its own key, and the workspace should get a separate one. Decide which key to use before attaching it, because the attachment can't be undone later. The workspace-level key that carries this permanence is called a customer-managed key.